**`structuredContent` as a fallback in the TypeScript MCP client**

`structuredContent` is a field of a Model Context Protocol (MCP) tool result holding data that an application can use directly. The TypeScript "Build an MCP client" tutorial (TypeScript MCP SDK 2.0.0 or higher) sends it to Claude only when the field is present and the result has no non-empty text block. In that case it is serialized to JSON and added as a Messages API text block.

```typescript
if (
  result.structuredContent !== undefined &&
  !result.content.some((block) => block.type === "text" && block.text !== "")
) {
  content.push({
    type: "text",
    text: JSON.stringify(result.structuredContent),
  });
}
```